**Porting note: keeping an agent's safeguards when moving from Python to Go**

A team rewriting its Claude Managed Agents (beta) integration from Python to Go keeps the same security decisions, but the field names change case. Java and PHP use camelCase for the multi-word names, while C# and Go capitalize the first letter as well. Work through the port one safeguard at a time.

1. **Tools off by default.** The agent toolset's `default_config.enabled` becomes `DefaultConfig.Enabled` in Go and C# (`defaultConfig.enabled` in Java and PHP). Keep it `false`, and enable only the tools this agent needs.
2. **Approval rules.** Each tool's `permission_policy` becomes `PermissionPolicy` (`permissionPolicy` in Java and PHP). Most tools take `auto`. Carry over `always_ask` wherever a tool's changes outside the sandbox cannot be undone, or wherever relayed end-user text should not be enough to trigger the tool.
3. **Web allowlists.** `allowed_domains` becomes `AllowedDomains` (`allowedDomains` in Java and PHP). There are two lists to port, one per tool: `web_fetch` gets just the sites the agent needs, and `web_search` gets the sites you want results from.
4. **Vault credentials.** An environment variable credential carries `injection_location`, spelled `InjectionLocation` in Go and C# (`injectionLocation` in Java and PHP), and `networking`, spelled `Networking` in Go and C#. The recommended values are request headers only, and `limited` networking naming only the hosts the key is for. This credential type is not available with self-hosted sandboxes.
5. **Spending cap.** `budget` becomes `Budget` in Go and C#. Set it on each session and each deployment, sized to what a run should cost. The amount is in cents, so "500" means $5.